Picture a multiagent Claude Managed Agents session in which one subagent has paused at the session's budget cap while a second thread is waiting on a tool ask. The tool ask outranks the cap at the session level, so the session does not report `stop_reason: budget_reached` in this case. Without such a pending ask, a session-wide pause at the cap fires `session.status_idled`, and the stream's `session.status_idle` event carries that stop reason. The paused subagent itself is reported by `session.thread_idled`, a webhook for child threads only that also covers a subagent waiting for input.